Months earlier, a backend engineer named Oskar had written his own layer of software just so Claude could reach outside tool servers. It opened connections, found out which tools existed and dealt with failures. He wondered whether that work was still required.

Before Anthropic announced the MCP connector on May 22, 2025, connecting to Model Context Protocol (MCP) servers required developers to build their own client harness to handle MCP connections, which is what Oskar had done. With the MCP connector, released in public beta, the Anthropic API handles connection management, tool discovery and error handling automatically. The developer adds a remote MCP server URL to the API request instead of writing client code. Anthropic said this reduces the complexity of building tool-enabled agents. The connector applies to remote MCP servers.